# `AgentDefinition.tools` (Python Agent SDK)

`tools` is an optional field of `AgentDefinition`, the dataclass that configures a subagent in the Python Agent SDK. Its type is `list[str] | None`, and it holds the names of the tools available to that agent. When `tools` is omitted, the agent inherits every tool available to subagents.

```python
from claude_agent_sdk import AgentDefinition

reviewer = AgentDefinition(
    description="Reviews code changes",
    prompt="You are a code reviewer. Report issues in the diff.",
    tools=["Read", "Grep", "Glob"],
)
```